Claude's stop checks run after each token (a small chunk of text) that a model such as "claude-haiku-4-5" generates for an Anthropic API request. The max tokens check asks whether output has hit the limit specified in the request. The natural ending check asks whether Claude generated an end-of-sequence token. The stop sequence check asks whether Claude encountered a predefined stop phrase. These conditions decide whether generation continues.